**Reference: The Tools of AI Producer by OpusClip, Sorted by Verb**

The Claude marketplace on claude.com lists AI Producer by OpusClip as a connector for editing videos with AI. Its listing says that a user can create an editable talking-head video, meaning a video centered on a person speaking on camera, from within chat. The entry shows 24 tool names. Each begins with a verb, and sorting by that verb gives three sets.

**Five tools begin with `list_`.** They are `list_projects`, `list_project_assets`, `list_versions`, `list_workspace` and `list_motion_assets`.

**Eleven tools begin with `get_`.** Four concern projects, the workspace and tasks: `get_project`, `get_project_asset`, `get_workspace_file` and `get_task`. Two name URLs: `get_view_url` and `get_export_url`. The remaining five are `get_transcript`, `get_editing_preset`, `get_motion_asset`, `get_pricing` and `get_chat_history`.

**Eight tools use a verb of their own.** Four name work on the video itself: `build_captions`, `enhance_voice`, `find_broll` and `frame_speaker`. The other four are `materialize_motion_asset`, `commit_workspace`, `finish_project` and `cancel_task`.

Reading across the sets shows how subjects recur. Motion assets have one tool in each set, which makes three in all: `list_motion_assets`, `get_motion_asset` and `materialize_motion_asset`. The workspace follows the same pattern with `list_workspace`, `get_workspace_file` and `commit_workspace`. Tasks have only two tools, `get_task` and `cancel_task`, and none of the 24 names pairs `list_` with tasks.